**Which calls take the place of my `while True` loop around `client.messages.create()`? I'd like the raw HTTP and CLI forms too.**

Two calls do it in Claude Managed Agents, which is in beta under the header `managed-agents-2026-04-01`. One creates a session, and the other streams its events.

- Create: `client.beta.sessions.create()` in Python, `POST /v1/sessions` over HTTP, `ant beta:sessions create` on the CLI.
- Stream: `client.beta.sessions.events.stream()` in Python, `GET /v1/sessions/{session_id}/events/stream` over HTTP, `ant beta:sessions:events stream` on the CLI.

This Python snippet uses an agent and environment that you created earlier:

```python
session = client.beta.sessions.create(
    agent={"type": "agent", "id": agent.id, "version": agent.version},
    environment_id=environment.id,
)
with client.beta.sessions.events.stream(session.id) as stream:
    client.beta.sessions.events.send(
        session.id,
        events=[{"type": "user.message",
                 "content": [{"type": "text", "text": "Hello"}]}],
    )
    for event in stream:
        if event.type == "session.status_idle":
            break
```

The session stores history server-side and emits `session.status_idle` when the agent has nothing more to do.